The auto mode classifier in Claude Code evaluates each action an agent wants to take and blocks those that look potentially harmful. Anthropic reported on August 7, 2026 that, in its internal evaluations, the classifier caught more dangerous actions than developers did when clicking through permission prompts by hand, and that its performance held up under third-party red-teaming. Anthropic added that sessions pause less often, so Claude works 9x longer between interruptions than under the previous default, across all Claude Code usage.